Creating, editing and reorganizing content in a Roam graph is something Claude can do, and the matching tool names include `create_page`, `create_block`, `update_page`, `update_block` and `move_block`. Alongside them are `delete_page`, `delete_block`, `add_comment`, `append_to_daily_note` and `setup_new_graph`. These ten tools are part of the Roam Research connector, which claude.com lists in the Claude marketplace for users of the note-taking tool Roam Research.